Lucía maintains the inventory system for a chain of bike shops and is writing a Model Context Protocol (MCP) server for it without a framework. Her first draft answers a successful lookup by sending back only the data, and she suspects that the reply needs an envelope.

She is right. Under the MCP 2026-07-28 schema, a successful, non-error response to a request is a `JSONRPCResultResponse`:

```ts
interface JSONRPCResultResponse {
  jsonrpc: "2.0";
  id: RequestId;
  result: Result;
}
```

None of the three fields is optional. `jsonrpc` holds the fixed string `"2.0"`, `id` is a `RequestId`, and `result` is a value of the schema's `Result` type. Lucía rewrites her success path so that it always emits all three, with the outcome of the lookup carried in `result`.